# Beyond tools: getting MCP prompts and resources into a Claude request

A Model Context Protocol (MCP) server can offer prompts and resources as well as tools. The `mcp_servers` parameter of the MCP connector (beta) suits remote servers when tool support is enough. An application that wants prompts or resources runs its own MCP client and uses the Anthropic SDK's client-side MCP helpers to convert what the server returns.

A resource has two possible destinations: a Claude API content block to include in a message, or a file object for upload. Each helper takes the resource as its argument.

| SDK | Resource to content block | Resource to file object |
| --- | --- | --- |
| Ruby | `Anthropic::Mcp.resource_to_contents` | `Anthropic::Mcp.resource_to_files` |
| PHP | `BetaMcp::resourceToContent` | `BetaMcp::resourceToFile` |
| Java | `BetaMcp.mcpResourceContents` | `BetaMcp.mcpResourceFiles` |
| Go | `mcp.ResourceToBlock` | `mcp.ResourceToFile` |
| C# | `BetaMcp.ResourceToContent` | `BetaMcp.ResourceToFile` |
| TypeScript | `mcpResourceToContent` | `mcpResourceToFile` |
| Python | `mcp_resource_to_content` | `mcp_resource_to_file` |

Prompt messages have one destination, Claude API message format. Ruby (`Anthropic::Mcp.message(message)`), PHP (`BetaMcp::message($message)`), Go (`mcp.ToMessage(message)`) and Python (`mcp_message(message)`) each convert a single message. Java (`BetaMcp.mcpMessages(messages)`), C# (`BetaMcp.Messages(messages)`) and TypeScript (`mcpMessages(messages)`) take the plural `messages`.

The helpers work alongside an MCP library. In Ruby that is the official `mcp` gem, added with `bundle add anthropic mcp`. In PHP it is the official MCP PHP SDK, added with `composer require "anthropic-ai/sdk" "guzzlehttp/guzzle:^7" "mcp/sdk"`. Go's helpers build on the MCP Go SDK, and C# takes its client from the official `ModelContextProtocol` package.